**Q: Am I right that Anthropic's Meeting preparer agent briefs you on counterparties as well as clients?**

Yes. Meeting preparer assembles both client and counterparty briefs ahead of calls. It is one of ten pre-built agent reference architectures that Anthropic has shipped for financial services work, and it sits in the research and client coverage group. Each reference architecture is a template bundling the skills, tools, and data connections a workflow needs, so a firm can adapt Meeting preparer to its own data sources and review steps. Drafting pitchbooks for client meetings is the job of a separate template in the same group, Pitch builder.